Claude Opus 5.6 has a wider reading list for thinking blocks than Claude Sonnet 5.6. The two share Claude Opus 5.5, Claude Sonnet 5.5, Claude Haiku 5.5, Claude Opus 5 and earlier Opus, Sonnet and Haiku models. Claude Opus 5.6 adds Claude Sonnet 5.6, Claude Fable 5.2 and Claude Mythos 5.2. In the other direction, Claude Opus 5.6's blocks have no other reader, and Claude Sonnet 5.6's have only Claude Opus 5.6. Any other switch away from either model is a downgrade, in which the Claude API drops that reasoning for the request.